Linear and Notion run official remote Model Context Protocol (MCP) servers that SEP-2567, created on 2026-03-11, cites as evidence that explicit identifiers are already the norm for durable resources. Linear's `create_issue` returns an issue id, which `get_issue`, `update_issue` and `create_comment` accept. Notion's `notion-create-pages` returns a page id, which `notion-update-page` and `notion-move-pages` accept. In both servers, one tool creates the resource and returns its ID, and other tools operate on it by taking that ID.